Filesystem paths in Anthropic Sandbox Runtime (srt) support git-style glob patterns on macOS, similar to `.gitignore` syntax. A `*` matches any characters except `/`, so `*.ts` matches `foo.ts` but not `foo/bar.ts`. A `**` matches any characters including `/`, so `src/**/*.ts` matches all `.ts` files in `src/`. A `?` matches a single character other than `/`, and `[abc]` matches any one character in the set.